Engineering, GTM, support, and data science are the four areas whose Slack channels Anthropic named when it described where @Claude sat inside the company. Its wording was that @Claude "sits in channels across engineering, GTM, support, and data science." The description refers to Claude Tag and comes from Anthropic's page for the on-demand webinar "How Anthropic works with Claude Tag in Slack".